**Q: What did Spotify's own engineers say about the speed of migrations with the Claude-based agent?**

Max Charas, Senior Staff Engineer at Spotify, addressed this in Anthropic's case study on the background coding agent that Spotify built with the Claude Agent SDK. "Our engineers are now able to execute fleet-wide migrations at a pace that simply wasn't possible before," he said. Fleet-wide migrations are code changes applied across many of Spotify's repositories at once. Charas continued: "It's a promising sign of how AI can reduce the complexity of maintaining large code bases and a clear signal of how AI is reshaping development velocity."